Three weeks after her wedding photography website went live, a photographer has a short list of chores. Her package descriptions need updating, couples have written to her through the form on the contact page, and she would like the site to use a web address that she already owns. She built the site with Sitelas, a plugin in the Claude marketplace for building, editing and publishing websites from the conversation, and she asks whether its job ended at launch.

According to its listing, Sitelas continues after publication. Once the site is published, the plugin "helps you edit it, answer its contact-form messages and connect your own domain." Each item on her list matches one of those three. Revising the package text is an edit, the notes from couples are contact-form messages she can answer with its help, and her own web address is the domain that Sitelas helps her connect.